An online ticket shop already traces its own web traffic and keeps only a share of the traces. Its seat-finder chatbot calls the Claude API, and the engineer notices that only some of those calls appear in the tracing tool, although deliveries look healthy.

The explanation may lie in the `traceparent` header, the W3C trace context that a request can carry. It includes a sampled flag. With OpenTelemetry export set up, the Claude API emits spans for model requests and for tool uses that it runs, but it emits no span for a request whose `traceparent` header has the sampled flag off.

To confirm, the engineer inspects the `traceparent` header on the requests that went missing. Where the flag is off, the absence is expected behavior. For a request that should produce Claude API spans, the shop must not send that header with the sampled flag off.